A marine biologist keeps a folder of loose Python scripts that ask Claude to tidy up dive-survey notes. The folder has no requirements file and no project configuration, just the scripts. A colleague helping her move from a 0.x client to 1.x offers to create a `pyproject.toml` so there is somewhere to write the new version.

The upgrade does not call for one. When nothing in scope declares the `anthropic` package, no manifest should be invented. That covers a bare scripts directory like this one, and also a project where `anthropic` arrives transitively, pulled in by another dependency.

The colleague updates the code for `anthropic` Python SDK 1.x and puts the install command in his handover notes. He first runs `pip index versions anthropic` to find the newest published 1.x release.